# Code review: a request for the Claude Dreams API

This Python snippet assembles headers and a body for `POST /v1/dreams`, the Claude API endpoint that starts a dream, an asynchronous job that reorganizes a memory store using past session transcripts. The Dreams API is in research preview.

```python
headers = {"Content-Type": "application/json",
           "Authorization": f"Bearer {api_key}"}
body = {
    "model": model_id,
    "inputs": [
        {"type": "memory_store", "memory_store_id": store_id},
        {"type": "sessions", "session_ids": monday_ids},
        {"type": "sessions", "session_ids": tuesday_ids},
    ],
}
```

**The beta header is missing.** Create a Dream is in beta, and requests must send `dreaming-2026-04-21` in `anthropic-beta`. Omitting `anthropic-version` and `anthropic-workspace-id` is fine, since both are optional.

**There are two `sessions` entries.** `inputs` takes exactly one `memory_store` entry and exactly one `sessions` entry, so the two lists must be merged.

**Merging needs checks.** `session_ids` accepts 1 to 100 IDs (`sesn_...`) with no duplicates. A session appearing in both lists has to be sent once.

**Confirm where the inputs live.** Each session must be in the same workspace as the dream. So must the memory store (`memstore_...`), which also must not be archived.

```python
headers["anthropic-beta"] = "dreaming-2026-04-21"

session_ids = list(set(monday_ids) | set(tuesday_ids))
if not 1 <= len(session_ids) <= 100:
    raise ValueError("a dream takes 1 to 100 session IDs")

body["inputs"] = [
    {"type": "memory_store", "memory_store_id": store_id},
    {"type": "sessions", "session_ids": session_ids},
]
```

One note for tests: responses list the session IDs in sorted order, so an assertion comparing the returned IDs with the submitted ones should compare sets or sorted lists.